# Briefing: known gaps before adopting the openshell-policy quickstart

**Subject.** `managed-agents/self-hosted-sandboxes/openshell-policy` in Anthropic's claude-quickstarts repository is a reference for holding Claude Managed Agents sandboxes on NVIDIA OpenShell inside a ceiling, a human-signed limit on network access. It has two phases: Discover works out in staging what an agent needs, and Run holds agents to the agreed policy. Its ARCHITECTURE.md lists 18 open points. These bear on whether a deployment will work as it stands.

**Agent features.** Agents that use memory stores or skills will fail. The sandbox image lacks a writable `/mnt/memory`, and the base policy has no memory or skill routes. Both must be added, and the routes proved, before such agents are used.

**Organization setup.** The host decodes the work secret to pick out the session token, and the secret's format is undocumented. Where an organization issues no per-session secret, every work item is refused.

**Untested parts.** By the document's account, Run has no demo, and admission's checks have not run against the API. The Claude reviewer, which serves Discover, has not run end to end. Its sessions carry no budget and are archived right after the verdict, with a failed archive ignored. The reviewer agent is not pinned to a version.

**File placement.** Because a ceiling's signature includes no serial or date, an earlier signed ceiling put back with its signature passes verification. The document advises keeping `policy/` where the account that runs the tooling, agentpolicy, cannot write ceilings. Its alternative is a serial that verifiers compare with the ledger, the quickstart's audit log.